**I'm building an MCP server with a research tool that pulls results from Wikipedia. After that I want the results turned into a readable report. What are my choices for getting Claude to write it?**

A Model Context Protocol (MCP) server in that position has two options.

The first is to give the server direct access to Claude. Once the research tool has fetched the Wikipedia results, the server itself asks Claude to summarize them. That works, though it adds significant complexity to the server.

The second is sampling. Here the server generates a prompt and asks the MCP client to call Claude for it. The client, which already has a connection to Claude, makes the call and returns the results to the server, which can then deliver the report.